**Where each Claude Agent SDK feature lives in a combined project**

Answering a question about hiring three senior engineers can involve many Claude Agent SDK features at once. A slash command from `.claude/commands` expands the request, `CLAUDE.md` supplies remembered company context, and a subagent from `.claude/agents` takes the financial analysis. The Bash tool executes `hiring_impact.py`. Scripts in `.claude/hooks` log activity according to the triggers in `.claude/settings.local.json`, and a style from `.claude/output-styles` adapts the communication to its audience. The Python example that arranges all of these in a single project directory is the Claude Cookbook's chief of staff agent, published September 12, 2025.